Devika, a systems administrator at a publishing house, has deployed the packaged Claude app to Windows PCs and now wants the older copies gone. Her first idea is to push a cleanup script through the system account.

That is the wrong account for a legacy `.exe` install of Claude Desktop. The removal has to run as each affected user, and not from the system account or an elevated session. For each user:

1. Quit Claude Desktop.
2. Open a Command Prompt and run:

```
"%LOCALAPPDATA%\AnthropicClaude\Update.exe" --uninstall -s
```

3. Wait until the command finishes, then delete the folder `%LOCALAPPDATA%\AnthropicClaude` and the Start menu shortcut `%APPDATA%\Microsoft\Windows\Start Menu\Programs\Claude.lnk`.

The cleanup matters for Claude Desktop on third-party (3P) because provisioning the `.msix` package leaves the legacy install in place, and opening it gives only tasks without the virtual machine.